Leasing agents at a property-management firm watch Claude draft tenant emails live in their console. They keep asking for a small badge that warns them when a draft was cut short, and the developer first tried guessing from whether the text ended in a period.

The Claude Messages API reports the answer directly in `stop_reason`, the field explaining why generation ended. With the Anthropic Python SDK, a streamed request exposes it on the `message_delta` event as `event.delta.stop_reason`. Check that it is set before acting on it:

```python
client = anthropic.Anthropic()

with client.messages.stream(
    model="claude-opus-5-6",
    max_tokens=1024,
    messages=[{"role": "user", "content": "Draft a lease renewal reminder."}],
) as stream:
    for event in stream:
        if event.type == "message_delta":
            stop_reason = event.delta.stop_reason
            if stop_reason:
                print(f"Stream ended with: {stop_reason}")
```

A value of `max_tokens` means the draft hit the 1024-token limit, which is the case that should light the badge.